# How to reconstruct what a Claude Code agent proxy profile deletion removed

Deleting an agent proxy profile, a reusable bundle of access policy for Claude Code sessions, removes its policy from everything it was bound to and deletes the credentials attached to it. The Compliance API feed lets you trace the effects.

1. Request the related activity types, and keep paging until `has_more` is `false`.

```
GET /v1/compliance/activities?activity_types[]=ccr_agent_proxy_profile_deleted&activity_types[]=ccr_agent_proxy_credential_deleted&activity_types[]=ccr_agent_proxy_destination_deleted
```

2. Find the `ccr_agent_proxy_profile_deleted` activity and note its `profile_id`.

3. Check `deleted_credentials_unknown` before reading `deleted_credential_count`. The count is best-effort. If the flag is true, the number could not be determined, and a count of 0 is no evidence that the profile had no credentials. In that case no per-credential deletion activities were emitted either.

4. When the count is known, collect the `ccr_agent_proxy_credential_deleted` activities with the same `profile_id`. Each deleted credential emits one, but a single profile deletion produces at most 100. A count of 130 therefore comes with no more than 100 individual records.

5. Sort the `ccr_agent_proxy_destination_deleted` activities for that profile by cause. A destination is a server to which a rule can send a session's allowed outbound requests. Those with `deleted_with_profile` true belong to this profile deletion. Those with `cascade_trigger_credential_id` set came from a cascading DeleteAgentProxyCredential on the destination's client TLS credential, and that field stays unset for the profile-delete cascade. At most one of the two fields is set on an activity, and an activity with neither records a direct DeleteAgentProxyDestination call.